**Per-tool-call nudge on Claude Sonnet 5.5: keep or drop?**

*Migrating an agent. The loop adds "stay inside the project directory" after each tool result, in a proper system message. Harmless at worst?*

Drop the every-result schedule. Claude Sonnet 5.5 can ignore instructions and reminders from you, the developer, when they come after every tool result, so the repetition may leave the rule unheeded. Reminders themselves are still available on this model. When you do send one, make it a separate mid-conversation system message placed after the `user` message that carries the `tool_result` blocks, and keep it out of any block containing the user's words.